"I only need the call and its ID," reasons the author of a playlist-building agent on the Claude API. After Claude Opus 5.5 asks for a catalog search, her code saves the `tool_use` block, discards the rest of the message, and returns the search result.

That shortcut removes something Claude relies on. After a tool result, Claude is continuing the same response, so it needs the reasoning that led to the call. That reasoning is carried in the `thinking` and `redacted_thinking` blocks of the assistant message.

The correct approach is to send that assistant message back whole when returning the result. Every `thinking` block and every `redacted_thinking` block goes in, in the order the response gave them. A developer who would rather not manage this by hand can use the tool runner, which sends the blocks back automatically.